**Fallback credit on the two Microsoft Foundry offerings**

Fallback credit is a beta feature of the Messages API. When a model refuses a request, the refusal returns a token, and a retry on another model that sends the token is billed as if the conversation had been on that model from the start. Microsoft Foundry offers the feature in two forms, and their model lists differ.

Microsoft Foundry (hosted on Azure) supports fallback credit in beta on the Messages API for four models:

- Claude Opus 5.5
- Claude Opus 5
- Claude Sonnet 5.6
- Claude Sonnet 5.5

Microsoft Foundry (hosted on Anthropic) has a longer list of ten. It covers those four and adds Claude Fable 5.2, Claude Mythos 5.2, Claude Fable 5.1, Claude Mythos 5.1, Claude Fable 5 and Claude Opus 5.6. The Azure-hosted list therefore has no model from the Claude Fable family, none from the Claude Mythos family, and no Claude Opus 5.6.

Because the feature is in beta, requests need a beta header. Beta headers on Claude Platform open up experimental features and new model capabilities before those become part of the standard API. Microsoft Foundry accepts any one of four values for fallback credit: `fallback-credit-2026-07-01`, `server-side-fallback-2026-07-01`, `fallback-credit-2026-06-01` or `server-side-fallback-2026-06-01`. The Claude API, Claude Platform on AWS and Claude Models on Google Cloud (Anthropic managed) take the same four. The header belongs on the first request as well as on the retry.